**`stop_reason` as the exit of the reminder loop**

`response.stop_reason` decides whether Anthropic's Python quiet-agent loop (beta, Claude API) keeps going. Any value other than `"tool_use"` breaks out immediately, so neither tool results nor a reminder get appended. When the value is `"tool_use"`, the tool results go in as a user message. The turn-scoped reminder, a system message lasting until the next user message, follows them if enough silent steps have built up.

```python
if response.stop_reason != "tool_use":
    break
messages.append({"role": "user", "content": results})
# later, when the reminder is due:
messages.append(
    {"role": "system", "content": REMINDER, "clear_at": "next_user_message"}
)
```

`REMINDER` is the text asking for an update.